An agency developer, Farah, juggles three client apps: one on Supabase, one on Convex and an older one on MySQL. She would like Claude Code to work with each app's data and needs to know which integration goes with which.

The `claude-automation-recommender` skill, in the claude-code-setup plugin of Anthropic's anthropics/claude-plugins-official repository, pairs each backend with an MCP server, its term for an external tool integration. For a Supabase project it recommends **Supabase MCP**, for direct database operations. For a Convex project it recommends **Convex MCP**, which offers live deployment introspection, running queries and mutations, and managing env vars and logs. For a PostgreSQL or MySQL database it recommends a **Database MCP** with query and schema tools.

Farah's MySQL app falls under that last recommendation. Since the skill is read-only, setting up any of the three is left to her or to a separate request to Claude.